# Pointing Claude at a button or label in an iOS app

To show Claude exactly which button or label you are talking about, add that element to your message from the iOS Simulator pane, a macOS public beta in Claude Code Desktop. The control for this is **Select element**, found under the device, or inside **More actions** when the pane is too narrow for the button. After clicking it, click the element on screen and choose **Add to chat** in the card that appears. Normal tapping and swiping resume once you click the button or menu option again. Claude Desktop v18.58791.0 or later is needed.